# Decision Guide: What Each Discovery Result Proves

While looking for a way to connect an owner's tool, the build-connector skill in Anthropic's Small Business plugin has Claude gather several kinds of evidence. The skill's discovery file says how far each one goes.

**If `ToolSearch` returns nothing,** conclude only that no matching connector is configured for the current session, because that is all the tool can find. A server may exist that hasn't been added yet.

**If `ToolSearch` returns the same tool twice,** check whether one is the owner's own entry and the other is the plugin's `small-business:<name>` registration. That pair is a single connector. Pick whichever entry is authorized, and prefer the owner's entry when both are.

**If the app appears at `zapier.com/apps/<product-slug>/integrations.md`,** conclude that it exists on Zapier and hold off on more. Claude is sent to this markdown mirror, rather than the HTML page, when the Zapier MCP isn't installed or reachable. It ranks below the MCP path in confidence because it doesn't establish which trigger or action is on offer, and that must be confirmed once the MCP connection is available.

**If the vendor's pricing page never mentions an API,** keep looking, since the file says most modern SaaS has one regardless. The places to try are `docs.<vendor>.com` or `developer.<vendor>.com` by WebFetch, then the vendor's support knowledge base searched for "API" along with the owner's account settings, and last the vendor's community forum.

**If the owner's account settings contain an API key section,** treat that as proof that an API exists, even an undocumented one.